**I'm new to security operations and have a small budget for detecting agent misbehavior. What do I measure first?**

Two metrics, which Anthropic's guide "Zero Trust for AI agents" advises instrumenting before you invest anywhere else in detection. The first is dwell time: how long passes between an anomaly occurring and a human becoming aware of it. The second is coverage: the fraction of alerts that actually get investigated. The guide singles these out because, it says, they are the two metrics that AI-assisted automation has the greatest leverage to move. It adds that they matter most when exploit windows shorten.